**Checklist: Switching Models in a Python Service That Streams Tool Input**

A service built on the Claude API with the Python SDK is moving from `claude-sonnet-4-6` to `claude-opus-5-6`. It relies on fine-grained tool streaming, which delivers tool input fragments without server-side buffering or JSON validation. These checks cover that feature.

1. **Leave the tool definition alone.** All Claude models support fine-grained tool streaming, so `eager_input_streaming` stays `True` and only `model` changes.

```python
import anthropic

client = anthropic.Anthropic()

with client.messages.stream(
    model="claude-opus-5-6",
    max_tokens=1024,
    tools=[
        {
            "name": "get_weather",
            "description": "Get current weather for a city",
            "eager_input_streaming": True,
            "input_schema": {
                "type": "object",
                "properties": {"city": {"type": "string"}},
                "required": ["city"],
            },
        }
    ],
    messages=[{"role": "user", "content": "Weather in Paris?"}],
) as stream:
    for event in stream:
        if event.type == "content_block_delta" and event.delta.type == "input_json_delta":
            print(event.delta.partial_json, end="")
```

2. **Confirm that the request streams.** The field works per user-defined tool and needs streaming enabled on the request.

3. **Confirm the API.** The Messages API is the one that supports the feature, with a status of Available for all models.

4. **Note the endpoint for data handling.** The feature's terms apply to `/v1/messages`: it is eligible for HIPAA readiness, and eligible for zero data retention (ZDR) with restrictions for the group of models called Covered Models.

5. **Recheck ZDR only where it is required.** Fine-grained tool streaming does not rule out a ZDR workload, since the feature is eligible. A model change is the moment to find out whether the new model is a Covered Model, because restrictions apply if it is.

6. **Keep the parse guarded.** Code that concatenates `partial_json` fragments may end up with invalid or incomplete JSON, including after a `max_tokens` stop.